On the Pro plan, running `/config` in Claude Code and switching on the Dynamic workflows row is a step to take before scanning code with the Claude Security plugin. The reason is that the scan's agents are coordinated by dynamic workflows. Any of three kinds of access meets the plugin's prerequisite for them: a paid plan, access to the Anthropic API, or a third-party provider, with Microsoft Foundry, Amazon Bedrock and Google Cloud's Agent Platform as examples.